Wait in place, or give up for now? For a Compliance API export of local sessions, which run on users' machines, the answer to a 503 depends on the cause. If the index or the captured content is unavailable, resend with exponential backoff and the same `page` value, since no data came back. If retention overrides cannot be evaluated, the condition may last an extended period, and the walk should not sit open. The message's last sentence tells you which applies: `Try again shortly.` for the first group, `Try again later.` for the second.